A wedding photographer named Tomas built a one-page portfolio as a plain HTML file. He wants an automated check of its links and buttons and asks what the first step would be for such a simple page.

The webapp-testing skill in Anthropic's anthropics/skills repository, which guides Claude in testing local web applications with Playwright, opens its decision tree with one question: is it static HTML? When the answer is yes, Claude is told to read the HTML file directly to identify selectors, the patterns a script uses to locate elements on a page. If that succeeds, Claude writes a Playwright script using those selectors.

The tree also has a fallback. If reading the file fails or gives an incomplete result, the page is treated as a dynamic web app, and Claude follows that branch, which begins by asking whether the server is already running.